`Betas` is the field that turns on beta features for a Message Batch in the Claude Go SDK. Its type is `[]anthropic.AnthropicBeta`, a slice of beta names. The struct carrying it is `BetaMessageBatchNewParams`, which describes the whole batch of asynchronous requests and is used with `client.Beta.Messages.Batches`.

```go
params := anthropic.BetaMessageBatchNewParams{
    Betas: []anthropic.AnthropicBeta{"output-300k-2026-03-24"},
}
```

The beta named in this example lifts the batch `max_tokens` cap to 300,000 on supported models, which exclude Claude Opus 5.6 and Claude Sonnet 5.6.